Before collecting output from asynchronously processed Claude API requests, a script has to find out that the batch is done. With the Message Batches API and the Anthropic Python SDK, it re-fetches the batch through `retrieve`, sleeping between attempts (60 seconds is one example interval), and stops when `processing_status` reads `"ended"`.

```python
import time

batch = client.messages.batches.retrieve(message_batch.id)
while batch.processing_status != "ended":
    time.sleep(60)
    batch = client.messages.batches.retrieve(message_batch.id)
```